# Briefing: The commerce-agents Messages API Runtime on Bedrock Mantle

**Setup.** Mantle is the AWS Bedrock endpoint that speaks the Messages API. The deployment guide for anthropics/commerce-agents connects the shopping agent to it with the standard AWS credential chain and model ids that begin with `anthropic.`:

```python
agent = ShoppingAgent(
    **common,
    config=ShoppingAgentConfig(
        model="anthropic.your-served-model", memory_model="anthropic.claude-haiku-4-5"
    ),
    client=AsyncAnthropicBedrockMantle(aws_region="us-east-1"),
)
```

Here `common` is a dict holding the `backend` and `skills_dir` arguments.

**Dependency.** `AsyncAnthropicBedrockMantle` arrived in release 0.91 of the `anthropic` package and is the newest client class in the guide's examples. The repository's packages declare `anthropic>=0.91`.

**Reach of the client.** Once `client` is supplied to `ShoppingAgent` or `MerchantAgent`, all calls go through it: the turn loop, memory extraction and the analysis delegate, which uses `messages.create`. Any async client from the `anthropic` package fits. Because the parameter is annotated `AsyncAnthropic`, a type checker needs a `cast` for a platform class such as this one.

**Long sessions on the 5.5 models.** The turn loop normally calls `messages.stream` and switches to `beta.messages.stream` when server-side clearing is on. Clearing is controlled by `clear_tool_results_above_tokens`. Past that count of input tokens, the server removes the oldest tool results from its own copy of the conversation before the model sees it, leaving the three most recent by API default. Stored history, signed thinking blocks and the gates' session state are left alone, and an extra log line reports the counts whenever something was cleared.

**Status and value.** Server-side context editing is in beta on every platform, so the field's default is 0 (off). The guide's value is 100,000, the API's own default trigger, since messages after the cleared results are re-read at every clearing and not served from cache.